A pharmacist on a health plan's review team recalls that a Medicare advisory committee once met about a therapy, and he wants to find that meeting. The committee in question is MEDCAC, the Medicare Evidence Development & Coverage Advisory Committee. The CMS Coverage MCP connector has a tool devoted to it, `cms_search_medcac`, which searches MEDCAC meetings.

The tool is listed in the Healthcare MCP Tool Reference of the Prior Authorization Review Skill, a Claude Code skill in Anthropic's `anthropics/healthcare` GitHub repository. It is the right choice here because the pharmacist is after a meeting and not a policy document. The connector's unified search, `cms_search_all`, is described as covering National Coverage Determinations, Local Coverage Determinations and Articles, while `cms_search_medcac` is the tool listed for committee meetings.